A product-tagging script for an online store calls Claude Sonnet 5. Its developer, wanting to be doubly sure that no reasoning text appears, sends this `thinking` field to the Messages API and gets a 400 error:

```json
{"thinking": {"type": "disabled", "display": "omitted"}}
```

The `display` field sets which text thinking blocks hold, and it can't be combined with `type` `"disabled"` or `"between_tools"`. Either pairing returns a 400 error. The fix is to drop it, since Claude Sonnet 5 accepts `"disabled"` alone:

```json
{"thinking": {"type": "disabled"}}
```

A related point matters for the code that parses responses. When Claude skips thinking, the response has no thinking block, whatever the `display` value. With `"adaptive"`, Claude determines whether to think, so even `"display": "summarized"` doesn't guarantee a block, and the parser shouldn't assume one.